**The amendment-history skill: purpose and modes**

Anthropic's claude-for-legal repository on GitHub includes the Commercial Counsel plugin, `commercial-legal`, for in-house commercial contracts work. One of its skills, amendment-history, is a file of instructions that tells Claude how to reconstruct the history of a contract that has been amended.

The skill file states the problem this way: "Contracts accumulate amendments. By the third amendment, nobody remembers what the original said or which version of a clause controls." To deal with that, the skill loads the base agreement (the original contract) together with all of its amendments and reads them in chronological order.

Two kinds of result are possible, each produced by its own mode. Mode 1 is a summary of what changed across the whole contract over time. It runs when the request mentions no specific provision, and its trigger phrases include "what changed", "summarize amendments" and "what does this contract look like now". Mode 2 is a provision trace. It follows one clause through every version to its current controlling language, meaning the wording that governs now. It runs when the user names a clause or topic, as in "where's the [clause]", "how did [term] change" or "find the indemnity".

The skill's description lists the situations it is meant for. These are requests like "what changed in this contract over time", "show me the amendment history", "where's the latest [clause]" and "how has [provision] evolved", and also the case where a user uploads multiple versions of an agreement. The plugin's README describes every output of the plugin as a draft for attorney review and not a legal conclusion.